**One plugin for a product manager's whole workflow**

A product manager's work runs from drafting feature specs and keeping a roadmap current to updating stakeholders, making sense of user research, studying competitors, and following product metrics. Anthropic packages help for all six of these jobs in its Product Management plugin, published in the knowledge-work-plugins repository on GitHub. Cowork, the agentic desktop application from Anthropic, is the environment the plugin mainly targets, although Claude Code users can run it too.